**Q: Nobody asked me for follow-up ideas after our `/claude-api hillclimb` run. Fine to leave that section off until they do?**

Include it without being asked. The final report on a Claude app's eval loop should proactively list what you'd try next, as concrete levers still on the table. Entries at the right level of detail look like these:

- `effort=medium` looked promising on latency, but the prompt wasn't re-tuned for it.
- The `summarize` tool description is still vague.
- The judge, the model that grades outputs, could move to `claude-sonnet-5-6`.

Each one names a specific thing that someone could change. Also add any idea that seemed to need a bigger change than the run's target allowed, so the owner learns about options that were out of reach this time.